A startup's technical lead is building two assistants, one that helps sellers analyze their sales and one that helps shoppers fill a cart. He plans to test several models but needs a first candidate for each.

Anthropic's "A guide to the anatomy of effective commerce agents" (Ali Shazal and Matthew Koen, September 2, 2026) recommends where to begin a sweep, meaning a run of the full eval suite across candidate models and effort levels. For merchant agents, which face the business, it suggests starting at Opus because their tasks are analysis-heavy. For consumer agents it suggests starting at Sonnet, because latency weighs more there.

These are starting points, and the guide says to let the numbers decide. It notes that Opus 5's lift on cart-driving tasks sometimes justifies the cost difference over Sonnet and sometimes doesn't, so his shopper assistant could end up on either.